**Turning Claude off in a channel's Claude Tag settings**

Turning Claude off is a change to a Slack channel's Claude Tag settings, and it is the action that keeps Claude out of that channel. Channel removal doesn't serve this goal. Once removed, a channel has no settings of its own and takes the on/off value that it inherits, such as its Slack workspace's. If that value is on, Claude answers the next time someone mentions it there. The Claude Tag API, which offers both actions, is in beta and limited to Claude Enterprise organizations.